After changing jobs in the middle of the year, a hospital nurse has two questions. He wants a quick idea of what his federal taxes will come to, and he is unsure which ways of filing are open to him.

The Intuit TurboTax plugin for Claude is listed for both of these. According to its listing in the Claude marketplace, the plugin gives fast federal tax estimates and helps users discover filing options, and it does so through tools powered by Intuit TurboTax. The estimates that the listing promises are federal ones, which fits the figure he is after.

He adds the plugin with the listing's "Add to Claude" button. Among the tools it names are `tax_estimate` and `tax_filing_options`.